**Fresh Cargo project, and I want Claude's JSON mapped onto my structs. Is there a single command that sets up the dependencies?**

This one does it:

```bash
cargo add anthropic schemars serde --features anthropic/schemars,serde/derive
```

It brings in three crates for typed structured outputs with the Claude Rust SDK: `anthropic`, `schemars`, and `serde`. The `--features` list switches on two features, written as crate/feature pairs: `schemars` on the `anthropic` crate, and `derive` on `serde`.

With those in place, you put `#[derive(Debug, Deserialize, JsonSchema)]` on your struct, importing `JsonSchema` from `schemars` and `Deserialize` from `serde`. Then name the struct in `client.messages().parse::<T>(params)`, and the SDK sends its schema as `output_config.format` and returns the deserialized value in `parsed_output`.